Two versions of a sales team's proposal-writing plugin hold almost the same files, yet the one stored long ago is rated `contained` and last week's is rated `privileged`. The developer finds nothing in the diff that explains the gap.

Timing may explain it. The rating is `reach`, the field in the Plugins API for Claude Enterprise organizations that summarizes how far a plugin version reaches on members' machines and beyond. The server normally works out this value when the version is stored, applying the rules of that time. An older version's value can therefore understate its reach.

Before rolling back to the old version on the strength of its lower rating, the developer can inspect what it holds. The API returns a version's files for review:

```
GET /v1/organizations/plugins/{plugin_id}/versions/{version}/content
```